# Pull request: use `best_effort` for interactive refusal retries (Python)

**Context.** We write our own retry after refusals on the Messages API, which is the one case where fallback credit (beta) must be wired up by hand. Our `send` helper passes the `fallback-credit-2026-07-01` beta, and the retry forwards the refusal's `fallback_credit_token` so that tokens the first model read from cache are billed at the read price.

**Problem.** The token currently goes out as a plain string. In that default form, a token that fails turns the retry into a 400 error, and the user gets nothing.

**Change.** The token is now wrapped in the object form:

```python
def send(model, messages, token=None):
    return client.beta.messages.create(
        model=model,
        max_tokens=1024,
        cache_control={"type": "ephemeral"},
        messages=messages,
        fallback_credit_token=(
            {"token": token, "mode": "best_effort"} if token else anthropic.omit
        ),
        betas=["fallback-credit-2026-07-01"],
    )


response = send("claude-opus-5-5", messages)
details = response.stop_details
if details and details.type == "refusal":
    response = send("claude-opus-4-8", messages, details.fallback_credit_token)
```

If the token fails now, the retry is still answered and is billed at the normal price.

**Reasoning.** A person is waiting on this path, so a served retry is worth more to us than the discount. Our background worker stays on the string form, because it catches the 400 and applies its own recovery logic.

**For reviewers.** Both calls share one helper and one `messages` list on purpose. The token redeems only if the retry repeats the prompt, tools, and thinking blocks exactly, so please don't edit those between calls. This path uses no server tools.